The Claude Academy course AI Fluency for students lists a practical outcome among the things learners can do by its end: configure an AI learning partner and a living learning journal. Both are meant to enhance the student's learning rather than replace it.